# Troubleshooting: getting Claude's text out of a Messages API response

**Symptom.** A call to the Claude Messages API through an Anthropic SDK succeeds, but code that treats the response's content as a single string does not produce Claude's answer.

**Cause.** The content field holds a collection of content blocks, and the words are inside the blocks of the text kind. The program has to iterate, pick out the text blocks and read their text.

**Fix.** Each snippet assumes that `message` is the response from a Messages API request. The test differs by language.

With the Python SDK, compare the block's `type` with `"text"`:

```python
for block in message.content:
    if block.type == "text":
        print(block.text)
```

The TypeScript SDK uses the same comparison on the result of `await client.messages.create(...)`:

```typescript
for (const block of message.content) {
  if (block.type === "text") {
    console.log(block.text);
  }
}
```

C# code calls the `TryPickText` method, which fills an `out` variable when the block is text:

```csharp
foreach (var block in message.Content)
{
    if (block.TryPickText(out var textBlock))
    {
        Console.WriteLine(textBlock.Text);
    }
}
```

In Go, the check is a type assertion to `anthropic.TextBlock` on the value that `AsAny()` returns:

```go
for _, block := range message.Content {
	if textBlock, ok := block.AsAny().(anthropic.TextBlock); ok {
		fmt.Println(textBlock.Text)
	}
}
```

**When porting code.** Watch the capitalization: the field is `message.content` in Python and TypeScript, and `message.Content` in C# and Go. The text follows suit, as `block.text` in the first pair and `textBlock.Text` in the second.